A CAD technician uses a drawing program in which pulling a shape with a modifier pressed behaves differently from pulling it plainly. She wants Claude's mouse drag to happen while that modifier stays down.

In the Claude Messages API, `ComputerLeftClickDragInput` is the input of the `computer` toolset's `left_click_drag` action, which clicks and drags from `start_coordinate` to `coordinate`. It includes a `text` field, an optional string that may also be null. The field gives a key combination to hold down during the action, for example "ctrl", "shift" or "ctrl+shift".

```json
{
  "start_coordinate": [200, 220],
  "coordinate": [480, 220],
  "text": "shift"
}
```

With this input, shift is held while the cursor drags between the two points. Despite its name, `text` here names held keys. An input with only the two coordinate arrays is also valid.